The 3-statement-model skill in Anthropic's anthropics/financial-services repository styles data cells by type in its default palette. Input cells, meaning historicals and assumption drivers, use blue `#0000FF` font on light grey `#F2F2F2` or white fill. Formula cells use black font on white. Cross-tab links, which pull from another tab, use green `#008000` font on white. A template's own color scheme or a user's instruction replaces these defaults.